Nine subsections on adverse events and serious adverse events (AE/SAE, 8.3.1-8.3.9) have to appear in Section 8 of a protocol drafted with Anthropic's clinical-trial-protocol skill, and ten statistical subsections (9.4.1-9.4.10) have to appear in Section 9. The reference list in Section 11 needs 30-60 entries organized by category, while Section 10 needs all of its operational subsections. These items are verified before finalizing, under the quality checks for Step 4 of the skill in the anthropics/life-sciences repository.